**Q: So what happens when a deploy on Ample Computer breaks? Does Claude have anything to go on, or is it just guessing?**

Claude has information to work from. With Ample Computer, the website and app hosting plugin in the Claude marketplace, Claude can read two kinds of logs: build logs and app logs. The plugin's listing also describes what happens on a failed deploy. Ample Computer tells Claude three things: what went wrong, who needs to fix it and how. That report goes to Claude directly, in addition to the logs that Claude can read.